Owners who serve a Claude Code plugin marketplace from an address such as `https://example.com/marketplace.json` need installs to work even though Claude Code downloads just that one file. The solution is to replace each relative-path `source` with something Claude Code can retrieve by itself. One option is a GitHub repository, written as a `source` object with `"source": "github"` and a `repo` value:

```json
{ "name": "my-plugin", "source": { "source": "github", "repo": "owner/repo" } }
```